**Can I just export ANTHROPIC_API_KEY on my Managed Agents worker box?**

*I want a cron job that checks the queue on my self-hosted Claude Managed Agents environment. The worker machine is already running, so I figured I'd put my API key there. Harmless, right?*

It isn't harmless. Setting `ANTHROPIC_API_KEY` on the worker host makes an organization-scoped credential reachable by the agent's tool calls. Move the cron job to a machine outside the worker host and give it the organization API key there.

For reference, the queue statistics endpoint and the stop endpoint for self-hosted Managed Agents (beta) will take either credential, the organization API key or the environment key. The recommended arrangement is the organization key, used from off the worker host.